The **Deployment events** group, one of the supported webhook event types in Claude Managed Agents (beta), covers lifecycle changes to scheduled deployments. A scheduled deployment lets an agent start sessions by itself on a cron schedule. Whenever one is paused, unpaused or archived, the platform emits a webhook event from this group. Code that subscribes to these events can respond to the new state as it arrives, with no polling loop against the Deployments API.